The `curl` checks against Dmitri's property-inspection server all pass, and he wants to see a photo travel from Claude into his product for real. His connector is added from its published Connectors Directory listing with approved hosts, and his account has file transfers, which use an experimental MCP extension.

He runs the test in an interactive Claude Code session. At the prompt, he asks Claude to send a test file to his tool, choosing a file from the folder where he started Claude Code. To test the other direction, he asks Claude to get a file from his tool. He approves the tool call and the transfer when Claude asks.

Each direction has its own proof. After an upload, the file is in his product. After a download, his storage has served a `GET` request for the file.